**I expect the Enterprise Search digest gives me one block for chat, one for email, one for files. Is that how it's laid out?**

No. The digest skill in Anthropic's Enterprise Search plugin tells Claude to organize by topic, project or theme rather than by source, merging related activity from different tools under one heading. Its example begins like this, with double-tilde placeholders standing for connected tools:

```
## Project Aurora
- ~~chat: Design review thread concluded — team chose Option B (#design, Tuesday)
- ~~email: Sarah sent updated spec incorporating feedback (Wednesday)
- ~~cloud storage: "Aurora API Spec v3" updated by Sarah (Wednesday)
- ~~project tracker: 3 tasks moved to In Progress, 2 completed
```

The skill's stated reason is that "users care about what happened, not where it happened."